**Q: Can actual people at Anthropic see my Anthropic Interviewer data? I thought it was all handled by automated analysis.**

Some people can. For sessions completed on or after March 23, 2026, Anthropic workers with a need to know are able to access your Study Participation Data. That term covers your interview responses, any associated survey or study metadata, associated account data, and participation metadata such as timestamps and session identifiers. Automated techniques are used in part of the research, to group related responses together, but that does not rule out human access. The condition for worker access is a need to know. Anthropic Interviewer is the research survey tool on Claude Free, Pro and Max.